Samuel has just edited the policy on an AWS encryption key and is about to connect it to his nonprofit's Claude workspace. He worries that a typo in the policy might go unnoticed until much later.

On Claude Platform on AWS, the check happens up front. According to the Anthropic Terraform provider's description of `external_key_id` on `anthropic_beta_workspace`, a customer-managed encryption key (CMEK) is validated against the Workspace when it is attached. A key-policy problem is therefore reported as an error on the request that attaches the key.

Samuel should watch the result of that request. One thing to confirm beforehand: on this platform the key is validated against the Workspace's own `compartment_id`, so if his policy uses the compartment condition, that value has to be in the policy before he attaches the key.